**Switching off fork mode in Claude Code**

By default, Claude can begin a fork (a subagent carrying the full conversation history) without being asked, from Claude Code v2.1.302, or from v2.1.232 in an interactive terminal session. To disable that mode altogether, give `CLAUDE_CODE_FORK_SUBAGENT` the value `0`:

```text
CLAUDE_CODE_FORK_SUBAGENT=0
```

If the goal is only to stop forks and keep the mode itself on, use the deny rule `"Agent(fork)"` in `permissions.deny` instead.